The automated tests for a museum guide app replay one question to Claude and count the messages that come back over the connection. The count is higher than the app's author predicted, and the extra messages contain no words.

Those extras are `ping` events. When a request to the Claude Messages API sets `"stream": true`, the reply arrives as server-sent events (SSE), and pings may be mixed in among them:

```sse
event: ping
data: {"type": "ping"}
```

The stream can hold any number of pings, and they can be dispersed throughout the response. One can land between a `content_block_start` and the first `content_block_delta`, for example. A test that fixes the total number of events, or that expects one content event to follow another directly, will therefore be unreliable. The author should drop events whose `type` is `ping` before counting or comparing.